**New code went live without a question**

Olena, a platform engineer, works in Claude Code's `auto` permission mode. She asked Claude for a small interface customization, and when the turn ended it was already running. She had expected to be asked.

Claude had written a mod, a Claude Code plugin whose code runs on events (v2.1.287 or later). In the `auto` and `bypassPermissions` permission modes, Claude Code can enable hot reloading without asking, and the mods Claude wrote load when the turn ends. Hot reloading also means that mods reload after each turn that changes their code.

To be asked first, Olena has two options. She can start a new session in `default` or `acceptEdits` mode, or she can switch to either mode before she asks for the session's first mod.